A product counsel reviewing a feature launch needs to know what her company has already promised users in public, without rereading the whole published document each time.

The privacy-legal plugin in Anthropic's claude-for-legal GitHub repository keeps that list in the "Privacy policy commitments" section of its practice profile. The cold-start-interview skill reads the company's privacy policy and records five things: the data categories it says are collected, the stated purposes, the retention commitments, the named third-party disclosures, and the user rights offered (access, delete, port, correct and so on). These are promises that the plugin's privacy impact assessment skill needs to check against.

The section notes the URL or filename it was extracted from and the date. It reflects the policy as of that date, so the template instructs: "If the policy changes, re-run setup or edit this section."